**Q: Our AWS organization locks out third-party accounts with RCPs. Will that matter for the EFS bucket, and what else should I settle up front?**

It matters. The setup for Enterprise Frontier Safeguards (EFS, in beta) on Claude Platform on AWS gives Anthropic access to your Amazon S3 bucket. If your resource control policies (RCPs) block outside accounts, you need an exception for Anthropic's AWS account. Put in that request early.

The other things to settle before setup begins are which cloud account will hold the bucket and which region it will be in. Anthropic's recommendation for the bucket is `us-east-1`. If you prefer another region, check it against the supported AWS regions.